**Honestly, why bother with MCP prompts? People can already type "help me plan a trip" into the chat.**

They can, but that is unstructured natural language. A Model Context Protocol prompt is a reusable template supplied by the server, and it changes the interaction in three ways.

First, the user selects a template, such as "Plan a vacation". Second, they give structured input through its arguments, for example New York to Barcelona, June 15-22, $3000, 2 travelers, with interests in beaches, architecture and food. Third, the workflow executes consistently because it is based on the template. If your server handles a common task with known inputs, a prompt defines those inputs up front, and the user still decides when to invoke it.